**Credentials for `anthropic_beta_organization_webhook`**

The `anthropic_beta_organization_webhook` data source, part of the public beta Anthropic Terraform provider, represents a webhook endpoint owned by the organization, and it needs an organization-level credential. The API answers with a 404 in two situations. The first is that Anthropic has not enabled the feature for the organization. The second is that the `org:admin` token is tied to a workspace other than the default one.